**Q: Our organization is in the Life Sciences Verification Program, yet one of my Claude Science messages still got flagged. Anything I should check?**

Check your selected use case. If your organization is in the Life Sciences Verification Program (beta) and your admin has assigned you more than one use case, confirm that the one currently selected matches the work you're doing in Claude Science (also in beta). If it doesn't, you can switch it. The Help Center article at support.claude.com/en/articles/16975617 shows how to check or switch your use case. This step applies only when you have several assigned use cases. For the kinds of requests that can be flagged, see the Help Center's model-switching articles for Opus, Sonnet, and Fable models.